Pending migrations can be previewed in Claude Code before Claude applies them, but only for four recognized commands: `manage.py migrate`, `db:migrate`, `alembic upgrade` and `prisma migrate`. In each case the list comes from the status command of the tool itself. A `migrate` command from some other tool is still held, though the report is just a note that the pending migrations can't be listed for it. These rules belong to the Blast Radius mod in anthropics/claude-code-playground.